**The Claude Tag setting that must be chosen per channel**

How Claude participates in a Slack channel is decided by that channel alone. No broader level passes a value down, so a channel that stores nothing ends up with `null`, even though settings like `model` would fall back to the workspace. The value is a reply mode object, shown in claude.ai as **How Claude participates**. In the Claude Tag API, a beta limited to Claude Enterprise organizations, its name is `reply_mode`.